**My tool function failed. How do I tell Claude?**

Use the `is_error` field of the tool result block, the block that carries your tool's outcome back to the Claude API. Set it to true if an error occurred while your code was executing the tool function. When the function ran without error, set it to false. A successful call in Python is reported like this:

```python
{
    "type": "tool_result",
    "tool_use_id": response.content[1].id,
    "content": result,
    "is_error": False
}
```

For a failed call, change the last line to `"is_error": True`. In both cases `tool_use_id` must match the ID of the tool use block that requested the call, which is `response.content[1]` in this example.